**Postmortem: the itinerary that never arrived**

*What happened.* Our travel-planning agent runs on Claude Haiku 4.5 through the Claude API, with thinking enabled and about forty booking tools. Late in a long session, a customer asked for a revised itinerary. Claude started reasoning, and the turn ended with no text for us to show.

*Direct cause.* The conversation reached the model's 200k-token context window, the space that holds the request together with the output being generated. Claude was still inside its thinking block when the limit arrived, so the output was cut off there and the text response never began. Models with a 1M-token window have the same failure at their own limit.

*A theory we ruled out.* We first blamed old reasoning for piling up. Claude Haiku 4.5 strips previous thinking blocks, so that was wrong. The thinking behind a tool request is input on the turn that carries the tool result. Once the next `user` turn begins, the API discards that block even when we pass it back, and its tokens stop counting.

*What had accumulated.* Stripping removes old thinking only. These items traveled forward after every finished tool cycle and kept occupying the window:

- the tools configuration
- all earlier customer messages
- Claude's earlier text responses
- each tool use block
- each tool result, including lengthy flight listings

The thinking block of the current `assistant` turn also counted, and it had to fit in what little space was left.

*Follow-up.* Our forty tool definitions take up window space on every request, whether or not Claude calls them. We will evaluate the tool search tool, which defers tool definitions to reduce that cost.